"A lot of new players are oversimplifying the support problem. They throw AI agents in the mix and think that will solve everything." That criticism, quoted in an Anthropic case study, came with an alternative: build systems to resolve Tier 2+ issues, the ones needing analysis, actions and empathy, instead of deflecting work of low value and low complexity. Some such issues get full automation, and on others human agents receive "AI superpowers." The speaker was John Wang, co-founder of Assembled, whose Assist product relies on Claude.